**OneSignal plugin: its three skills**

The OneSignal plugin for Claude Code includes three skills, each handling one stage of onboarding an app onto OneSignal. They are named `setup`, `credentials` and `verify`, and they run in that order. The first installs the SDK, the second deals with push keys and related console steps, and the third confirms on OneSignal's side that a message was actually delivered.